A customer-managed key, which you create in AWS KMS and attach to an Enterprise Frontier Safeguards (beta) workspace on Claude Platform on AWS, leaves a record in AWS CloudTrail. Once the key takes effect, CloudTrail shows `Encrypt` or `Decrypt` calls on it, but not one for each request. Every call outside your team should show `userIdentity.invokedBy` as `aws-external-anthropic.amazonaws.com`, the AWS service principal that your key policy allows.